# How changes to the Claude Desktop account block reach devices

Two settings in the Enterprise Admin Console define Claude Desktop's block on other accounts. The **Block other accounts after a member signs in** switch keeps personal accounts and other organizations' accounts out of the app, and the **Allowed organizations** list names the exceptions. Editing either one doesn't alter every device at that moment. A device learns of the edit the next time a user uses Claude Desktop on it while signed in to your organization.

A change that permits more accounts, such as adding an organization to the list, takes effect without restarting the app. Versions before Claude Desktop 6.28899.2 behave differently: standard Claude Desktop waits until its next start to apply the change, and the user might have to quit and reopen the app two times.

How to speed delivery depends on who is signed in at the device.

If that user is signed in to your organization, ask them to quit Claude Desktop and open it again. The app has to be quit, because closing the window doesn't do the job.

If a blocked account is signed in, the device receives nothing. The person has to log out and then sign in to your organization. Someone with no account in your organization can't take that path, so the block has to be removed locally: once signed out, the person quits Claude Desktop and deletes the file `saved-org-lock.json` from the application data directory. The block is set again if a user later signs in to your organization on that device with the switch on.